**Migrating live conversations from an older Claude model**

Moving an in-progress conversation to any Claude model keeps its reasoning readable if the thinking blocks came from Claude Opus 4.8, Claude Sonnet 5, Claude Haiku 4.5, or an earlier Opus, Sonnet, or Haiku model. A rollback is less forgiving. Once a newer model such as Claude Sonnet 5.5 has added turns, sending the history back to one of those older models retains just the thinking that the older group itself produced. The remaining blocks are skipped for that request, unbilled and without an error.